Claap's plugin for Claude offers retrieval tools prefixed `get_` and listing tools prefixed `list_`. The retrieval tools include:

```
get_company
get_company_view
get_contact
get_contact_view
get_deal
get_deal_view
get_email
get_recording
get_recording_transcript
get_recording_view
get_recordings
get_user
```

Among the listing tools are:

```
list_admin_automations
list_companies
list_company_fields
```

Their names span companies, contacts, deals, email, recordings, users and admin automations.